**Q: The API behind my MCP tool goes down sometimes. There's nothing Claude can do about that, so what would a "next step" even be?**

The next step is what Claude should pass on to the person. When neither Claude nor the person using Claude can fix an MCP tool failure, write that instruction into the error message.

On a meeting-room booking server, for instance, the `find_available_rooms` tool depends on the company's booking API. While that API is down, the tool fails no matter what Claude changes in its call. A suitable message is:

```plaintext
The booking API isn't responding. Tell the staff member to try again later.
```

It states the cause and gives Claude something specific to say to the staff member.